**What does the ncr-writeup skill in Claude for Manufacturing actually produce?**

It writes the nonconformance report, or NCR. The skill is part of Anthropic's Claude for Manufacturing plugin, which lives in the anthropics/claude-plugins-official GitHub repository. The report it produces covers four things. It records what was found and measured. It names the specific requirement that the finding violates, cited to its document and to a locator inside that document. It states how many parts are actually suspect, and explains why that scope was chosen over a narrower one. Finally, it records where every suspect part physically is, across all five locations. The plugin's README describes the project as a reference implementation that is not actively maintained or monitored and is provided AS IS, without warranty.